Finding and winning public-sector work from inside Claude is the stated aim of one Claude marketplace listing built for businesses whose customers are US state and local governments. The way it works, as the listing describes it, is that a person asks in plain language and the tool runs the search over its own government data. That listing is Civic IQ, and the claim about helping companies find and win work is the listing's own.